**Bash permission tip and collapsed peer messages in Claude Code 2.1.247**

Bash permission prompts in Claude Code gained a tip pointing to auto mode in version 2.1.247, together with a one-keystroke option labeled "Yes, and switch to auto mode". Cross-session peer messages, which come from other sessions, changed in the same version. By default they collapse to a one-line preview:

```
Message from @<sender>: <first line>
```

Pressing Ctrl+O expands the preview to the full body.